The `thinking_tokens` count, found at `usage.output_tokens_details.thinking_tokens` in a Claude Messages API response, shows how many tokens the model spent thinking. It matters for extended thinking, the deprecated mode for earlier models in which a request sets a budget with `budget_tokens`. Because that budget is a target that Claude can stop well short of, the count may be much lower than the budget, and comparing the two helps when adjusting it.